Nadia has just added a tool to her Python MCP server that fetches the text of a stored document by its ID. She wants to confirm that asking for "deposition.md" really brings the text back.

A single run in the MCP Inspector, the browser-based tester included in the Python MCP SDK, answers that. She starts it with `mcp dev mcp_server.py`, opens the local URL, connects to her server and goes to the Tools section. There she selects her document-reading tool, `read_doc_contents`, and enters "deposition.md" as the document ID. She then clicks "Execute Tool", which is the button's name in version 2, the version that `mcp dev` now starts. Version 1 called the same button "Run Tool".

The inspector executes `read_doc_contents` and shows the success status along with the returned data, so Nadia can read the document text herself.